A manufacturing firm keeps its plant-control code on a Git server reachable only inside the office network. The administrator of its self-hosted Claude Managed Agents server has already allowed the host, yet the server still won't connect, because the name resolves to an internal address.

Allowing a host isn't enough in this case. For any hostname not marked otherwise, the server connects only to its public addresses. The marking is `git.private_hostnames`, which lists the hostnames from `git.allowed_hostnames` that resolve to a private address.

```yaml
git:
  allowed_hostnames:
    - git.example.com:8443
  private_hostnames:
    - git.example.com
```

Notice that the port appears only in the first list; entries in `git.private_hostnames` are written without one. The setting has no default and is file-only, with no environment variable. It goes in `compose.config.yaml` for Docker Compose, or in the `server.config` value of the server Helm chart for Kubernetes.